**Q: Setting up Claude on Microsoft Foundry, and I have to choose between hosting on Azure and hosting on Anthropic. Does it matter for fetching URLs?**

It does, since the hosting decides which versions of the web fetch tool you can use through the Messages API. Deployments hosted on Anthropic support all versions. Deployments hosted on Azure support `web_fetch_20250910` alone, the basic fetch.

The later versions add features. `web_fetch_20260209` has dynamic filtering, which lets Claude filter fetched content with code on Claude 4.6 and later models and Claude Mythos Preview. `web_fetch_20260309` has dynamic filtering and cache bypass, and `web_fetch_20260318` also adds response inclusion control for agentic workflows. If you need any of those three features on Foundry, choose an Anthropic-hosted deployment. For basic retrieval of webpages and PDFs, either option works with all models.